**Reaching a connected tool in Claude without a prompt**

Typing a message is not required to bring up a connected tool in Claude; it can be opened directly. For tools in frequent use, Claude offers pinning, with two destinations: the + menu and the sidebar. Anthropic's Claude changelog lists both abilities under its update to interactive connectors, the feature that shows connected tools inside Claude.